An encrypt/decrypt round runs at the moment an AWS KMS key is attached to a Claude Platform on AWS workspace, and it stands in for a dedicated validation step, which the platform doesn't have. A customer-managed encryption key (CMEK) with a bad policy can therefore be registered and show its problem only on attachment. The grant to look for in the key policy is access for the service principal `aws-external-anthropic.amazonaws.com`.